**CyberAgent's Code with Claude talk by the MG-DX tech lead: any architecture or measured results in it, or only process?**

Both are on the agenda, alongside the process material. The description of the Code with Claude session on CyberAgent says that the tech lead of MG-DX presents the agent and workflow architecture they built in order to move from "using AI" to "delegating to AI." It also says the speaker shows what those changes look like in the metrics. These two topics accompany an account of how they redesigned their development process around AI as a default assumption, so the session is described as covering the process, the architecture and the metrics.